**Two rows, one conversation**

Aisha, a QA engineer, keeps many test investigations going in Claude Code's agent view, the research-preview screen that `claude agents` opens to list background sessions (conversations that run without a terminal attached). She picks a stopped row about a flaky checkout test and gets `This conversation is already open in another running Claude session`. She checks her terminal tabs and finds nothing there.

The holder is another background session on her machine, which has the stopped session's saved conversation open. Agent view and `claude attach` both refuse to open the stopped session while that's so.

She has two options. She can use the background session that already holds the conversation and carry on there. Or she can stop that session and then open the original one again.